Who does this key act as, where is it accepted, and what will end it? For any key that calls the Claude API, all three answers follow from one property. One kind acts as a person, another acts as a service account, and an older kind acts as no one and stays inside the workspace where it was made. That property is the Developer API key's type, and its three values on Claude Platform are personal key, service account key, and legacy workspace key.